**I've been reading `publish_policy` on resolved library submissions as our org's Publishing setting. That's right, isn't it?**

That reading fits a different activity. In the Compliance API feed (`GET /v1/compliance/activities`), the `publish_policy` on `org_library_submission_created` is the organization's Publishing setting at submission time. On `org_library_submission_resolved`, the field of the same name describes how that particular submission was resolved, whatever the organization's setting. There, "review" means a library reviewer accepted or denied it, and "open" means it was accepted on submission with no reviewer involved. The field is optional and nullable on the resolved record, and its enum also lists "off" and "unspecified".